**I'm new to this. When the breakdown-diagnosis skill in Claude for Manufacturing suggests what might be wrong, I assume it's just a ranked list of causes and I take the top one on faith?**

No. The breakdown-diagnosis skill in Anthropic's Claude for Manufacturing plugin has a citation rule that covers every candidate cause, meaning every possible explanation it offers for the failure. Each one has to carry the specific evidence behind it, and that includes the specific prior work order numbers. A work order is the maintenance record a technician closes out with a note of what was found. The numbers are required so that the technician can read what was actually done last time "rather than taking a ranked list on trust."